"Run it in a VM" is the warning that accompanies one computer-use project in Claude Quickstarts, where VM means virtual machine. The project operates directly against the macOS desktop, whereas the collection's Computer Use Demo is containerized. Written for teaching, as a native-macOS reference implementation of a computer-use agent, it appears in the anthropics/claude-quickstarts GitHub repository as Computer Use Best Practices.